**The admin role and Admin API credentials in Claude Console**

The `admin` organization role in a Claude Console organization is what lets a person obtain admin-level credentials for the Admin API, the interface for managing members, workspaces, invites, and API keys programmatically. A user who holds this role can create a Console Admin API key, which starts with `sk-ant-admin...`, or sign in with the `org:admin` scope to receive an access token. Members with another role, such as `developer` or `billing`, can do neither of those things.